**`CLAUDE_AX_PREPARK_MS` and screen reader mode in Claude Code**

`CLAUDE_AX_PREPARK_MS=50` restores a pause that Claude Code's screen reader mode stopped making in version 2.1.287. From that release, screen reader mode writes new or changed lines without first pausing with the cursor at the start of the line. To bring the earlier behavior back, set:

```
CLAUDE_AX_PREPARK_MS=50
```